**Agentic review in the Deploy stage**

Agentic review, meaning code review carried out by agents, is applied in layers during the Deploy stage of the AI-native software development lifecycle (SDLC) in Claude Academy's AI-native SDLC playbook. Human review does not disappear: it is reserved for regulated and critical code. At the traditional end of the spectrum, humans review every line of code.